**If I allow edits to a folder, do I also have to allow reads?**

*Quick sanity check on my Claude Code settings. I've allowed `Edit(/src/**)`. Claude obviously has to look at files before changing them, so should I add `Read(/src/**)` next to it?*

You can skip it. In Claude Code, an `Edit(...)` allow rule also grants read access to the same path, so a matching `Read(...)` rule adds nothing. This single entry in `permissions.allow` is enough:

```
Edit(/src/**)
```

That rule applies to the Edit, Write and NotebookEdit tools and brings read access to `/src/**` along with it. The extra read access is limited to the path named in the `Edit(...)` rule, and it is a property of allow rules specifically.